# Worked example: shipping a fix from the default branch, then backing out

Priya has spent a terminal session in Claude Code fixing a date-parsing bug in a private GitHub repository. Her checkout is on the default branch and nothing is committed. She wants to use `/ship`, the Claude Code command that can commit, push, and open a pull request as her before Claude reviews the change.

She stays in the session where the fix was made. Claude writes the commit message from that session's conversation, and everyone who can see the pull request will be able to read the message.

```
/ship
```

Because she's on the default branch, `/ship` creates a new branch and switches her checkout to it. A line ending in `(esc to cancel)` describes the commit that's coming. She lets a few seconds pass, and `/ship` continues automatically and commits.

A second line ending in `(esc to cancel)` appears before the push. Priya remembers a scratch file, `debug.txt`, that went into the commit, and presses `Esc` before the window closes. The push doesn't happen.

Canceling at this point doesn't remove the commit that `/ship` made. In her shell, she undoes it while keeping her files, then sets the scratch file aside:

```
git reset HEAD~1
git stash push -u -- debug.txt
```

She types `/ship` again and lets both notices run out. `/ship` commits, pushes the branch, and opens the pull request, and Claude's review follows. After the watch (Claude's ongoing work on the pull request) ends, `git stash pop` brings `debug.txt` back.